A customer-success director wants to watch live meeting insights on a screen, while her engineer's server currently just processes the streams and stores the results. They disagree on whether a user interface is mandatory and on how one would get its data. The server uses Zoom Realtime Media Streams (RTMS), and the `zoom-rtms` skill in the partner-built Zoom plugin treats the frontend as optional, because RTMS is a backend service. The engineer's server needs no interface to do its work.

If they add one, the skill names two forms: an app built with the Zoom App SDK, or a web dashboard. Either consumes processed stream data from the backend over a transport such as WebSocket, SSE or another option. The director's screen would therefore read from the engineer's backend, which remains the part that ingests and analyzes the media.